Chunking rules in the Claude API's citations feature differ for each of the three supported document types. Chunks are the smallest pieces of a document that Claude can cite. For a PDF, the API extracts the text and chunks it into sentences. For a plain text document, it chunks the content into sentences. For a custom content document, it takes your content blocks as they are and does no further chunking.